**Q: I've been trying the Latest channel in Claude Desktop for a while and I'm thinking of going back. If I flip the setting to Stable, what actually happens to my app?**

The build you have stays in place for the time being. Anthropic's November 17, 2026 changelog entry explains that after a switch from Latest (the opt-in channel with more frequent builds) back to Stable (the default channel), Claude Desktop keeps its Latest build until a newer Stable release comes out. Until that release appears, you don't get Stable updates, and that includes any security fixes. Changing the setting therefore doesn't immediately put you on a Stable build; the move takes effect when a newer Stable release is out.